**Frozen system prompt, deterministic tool order, volatile content placement**

These three phrases name the architectural concerns of prompt caching in the Claude API. A frozen system prompt is one whose bytes do not change between requests. Deterministic tool order means the tools are listed in the same sequence on every call. Volatile content placement is the question of where changing material goes in the request. All three matter because caching is a prefix match, so a difference invalidates everything that follows it, and the way a request is built decides whether the cache is hit.